An employee advocacy lead at a consulting firm wants a new post to reach colleagues in the chat tool they already watch, which is Slack. Afterward he needs to know which people engaged.

The Ordinal connector for Claude covers both steps. Its Claude marketplace listing says that it can boost posts to Slack and track Amplify links to see who engaged. Because the connector lets Claude work inside his workspace on Ordinal, a social media platform for business-to-business teams, he can ask for the boost and later ask who engaged, all from a conversation with Claude.

These tools appear in the connector's list:

```
ordinal_list_slack_boosts
ordinal_list_amplify_links
ordinal_list_amplify_engagers
```